PR Steward, the Claude Code agent for GitHub pull requests you open, treats review requests by size. For a small request, such as a rename or an added test, its default is to push the change and resolve the thread. For a large or design-level request, it replies, and it doesn't push or resolve the thread unless the reviewer says which change to make. These defaults describe what it aims to do when you give no instructions.